**Eager input streaming outside Python and TypeScript?**

*Our services are Go and Ruby, with some Java, C# and PHP. Is eager tool-input streaming missing from those Claude SDKs?*

All five support it. Eager input streaming, which makes the Claude API send a tool's input fragments as they are generated instead of buffering each parameter, is a field on the tool param type in the Go, Java, Ruby, C# and PHP SDKs. Its spelling follows the language, so look for one of these forms:

- `EagerInputStreaming`
- `.eagerInputStreaming(true)`
- `'eagerInputStreaming' => true`
- `eager_input_streaming:`

Ruby has one more route. When a tool is a `BaseTool` subclass, the class from which the beta tool runner generates the schema, set the option like this:

```ruby
tool_options eager_input_streaming: true
```

Use it on user-defined tools in streamed requests; it is not a valid field on server tools such as `web_search`.